Beta or research preview status doesn't always put a Claude Platform feature outside the customer's key. Memories and memory versions are encrypted with it, as are the memory stores (beta) that contain them. Dreams, a research preview, get the same treatment. All of these belong to Claude Managed Agents (beta) and appear on Anthropic's list of data encrypted under customer-managed encryption keys (CMEK).